The Claude for Microsoft 365 add-ins, which run in Excel, PowerPoint, Word, and Outlook, send the user's conversations to Anthropic. What is sent includes the content Claude reads from open workbooks, documents, presentations, email, and calendar, along with any files the user attaches. This happens even though the add-ins also store chat history locally in the browser.